SEP-2133, the Final Model Context Protocol extensions proposal created 2025-01-21, lets MCP SDKs implement extensions (MAY), meaning optional additions that go beyond the core protocol. An SDK that implements one MUST leave it disabled by default and require an explicit opt-in before it is active. The SDK's documentation SHOULD also list which extensions are supported. Since the SEP is a historical record, the current specification governs any later changes.